**I've made plenty of plain Claude API calls and now want Claude to work with my own functions. How deep does the Claude Academy course go on that?**

"Building with the Claude API" on Claude Academy devotes a whole module to it, named "Tool use with Claude". After an introduction and a project overview, you get lessons on tool functions, tool schemas, handling message blocks and sending tool results. It then covers multi-turn conversations with tools, implementing multiple turns, using multiple tools and fine-grained tool calling. Two specific tools have their own lessons: the text edit tool and the web search tool. A quiz on tool use with Claude ends the module.